**Time to rotate our encryption key. I figured I'd create a new key and swap the `external_key_id` on my `anthropic_workspace`. Will that work?**

It won't. In the Anthropic Terraform provider, `external_key_id` holds the ID of the customer-managed encryption key (CMEK) configuration for a Workspace, and it is write-once. After a key has been attached to a Workspace, it cannot be detached or replaced, and a Terraform plan that changes the value fails.

Rotation happens outside Terraform's `anthropic_workspace` resource. To rotate key material, rotate the underlying key on your cloud KMS (key management service). The `external_key_id` stays the same through that rotation, so the argument in your configuration needs no edit.